Choosing how to reference an agent when opening a session in the Claude Managed Agents beta comes down to whether its settings should change. If the configuration should run as stored, two options exist: supply the ID as a string to get the latest version, or supply a pinned-version object (`type: "agent"`) to control exactly which version runs. If some settings should differ for this one session, the `agent` parameter needs its third form, the overrides object marked `type: "agent_with_overrides"`.